**Q: Our Claude Code sessions run with `CLAUDE_CODE_PROVIDER_MANAGED_BY_HOST`. Why would `SSL_CERT_FILE` in settings stop having any effect?**

A: Claude Code 2.1.300 changed how those sessions treat certain variables. A `CLAUDE_CODE_PROVIDER_MANAGED_BY_HOST` session now ignores four kinds of variable when they appear in settings: CA-bundle, tool-proxy, git TLS and git config variables. `SSL_CERT_FILE` is the example the changelog gives. The rule is narrower under Claude Desktop, where these variables are ignored only in project settings. So check two things: whether the session runs under Claude Desktop, and, if it does, whether the variable sits in project settings.